`incident-investigate` is the investigation skill of Anthropic's claude-tag-oncall plugin for Claude Tag. It triages and investigates, reports findings that a human can check, and fixes the problem where possible. It runs mainly in incident channels, the short-lived Slack channels opened per incident. It also works in a team's standing monitoring channel, in the thread of whatever raised the issue, when an alert lands (posted by a bot or typed by a person) or when someone asks there.